**My Zoom RTMS integration already handles meetings. For webinars I assume I just read `webinar_uuid` from the payload instead?**

No, that assumption is mistaken. According to the zoom-rtms skill in the Zoom plugin of the anthropics/knowledge-work-plugins repository, the webinar payload in Zoom Realtime Media Streams (RTMS) still uses `meeting_uuid`, not `webinar_uuid`, so keep reading the same field.

What changes is the webhook event, which is `webinar.rtms_started` for Zoom Webinars instead of `meeting.rtms_started`. You also have to add the webinar scopes and the webinar event subscriptions to your app, for example the scope `webinar:read:webinar_audio` and the event `webinar.rtms_stopped`. Apart from those differences, the skill says webinars work the same as meetings, and it refers to `references/webhooks.md` for details.